Signing an MCP tunnel's server certificate on OpenSSL 1.1.x rules out `-copy_extensions`, which requires OpenSSL 3.0 or later. A manual install of Anthropic's Helm chart version 2.1.0 (MCP tunnels on Claude Platform are in research preview) therefore lists the SAN, authority key identifier and `serverAuth` usage in a file. With the tunnel domain exported as `TUNNEL_DOMAIN` and a signing request at `/tmp/server.csr`, the CA issues a 90-day certificate, reading that file through `-extfile`:

```bash
cat > data/tls.ext <<EOF
subjectAltName = DNS:${TUNNEL_DOMAIN},DNS:*.${TUNNEL_DOMAIN}
authorityKeyIdentifier = keyid,issuer
extendedKeyUsage = serverAuth
EOF

openssl x509 -req -in /tmp/server.csr \
  -CA data/ca.crt -CAkey data/ca.key -CAcreateserial \
  -out data/tls.crt -days 90 \
  -extfile data/tls.ext
```